**Loading a Claude Code plugin when you can't pass a flag**

Some Claude Code sessions start in a way that leaves no room to add `--plugin-dir`, the flag that normally loads a plugin from disk. An environment variable covers that case from v2.1.280 onward: put each plugin's absolute path in `CLAUDE_CODE_PLUGIN_DIRS`. Trying to define it in project settings or local settings won't work, because those settings can't set it. If the plugins stay absent even though the variable is set, keep in mind that managed settings can disable it, along with the `--plugin-dir` flag itself.